To weed out repeated records, the developer of a stock-photo captioning service wrote a filter that drops any trace row whose name and token counts match an earlier row. Now and then it discards a real request that merely looked alike.

The repeats have a known cause: OpenTelemetry spans for the Claude API can arrive more than once, for example when a delivery is retried. A trace is the full record of one request through the system, and a span is one step in it. The reliable key for a span is its trace ID together with its span ID.

She should replace the look-alike filter with one that keeps a single row per pair of trace ID and span ID, then sum tokens. This step is needed when the observability platform doesn't remove duplicates itself.